Whether prompt caching is working for a C# application can be checked from the Claude API response itself. Look at the usage figures that come back with the message, where two token counts concern the cache. The SDK names them `response.Usage.CacheCreationInputTokens` and `response.Usage.CacheReadInputTokens`, and they are the fields to use for confirming hits.

```csharp
Console.WriteLine($"created: {response.Usage.CacheCreationInputTokens}, read: {response.Usage.CacheReadInputTokens}");
```